**I assumed the Rails Query plugin is raw SQL only and just for a local database. Correct?**

No, that is mistaken on both counts. Rails Query, Lewis Buckley's plugin in the Claude marketplace, accepts queries written in either ActiveRecord or SQL, and it supports remote execution via Kamal, so it is not limited to running locally.

Its listing names three further capabilities: introspection of the schema and models (inspecting how they are structured), EXPLAIN, and pagination (getting results a page at a time). All of this goes through the `rails query` command and is read-only. The plugin targets the database of a Ruby on Rails 8.2+ app, so the version condition applies whether you write ActiveRecord or SQL.